Unanticipated problems (UP) are defined, reported, and reported to participants under three headings grouped as 8.4. That group closes Section 8, Study Assessments and Procedures, after efficacy assessments (8.1), safety and other assessments (8.2), and adverse events and serious adverse events (8.3). Stopping the study intervention, a participant's discontinuation or withdrawal from the study, and being lost to follow-up are treated earlier, as the three parts of Section 7. The layout is the one fixed by the clinical-trial-protocol skill in Anthropic's anthropics/healthcare GitHub repository.